Hana teaches a coding workshop and wrote two checks for Claude Code: one screens what participants submit to Claude, and the other screens configuration changes. If either check crashes, she wants the action refused.

The `.catch` handler shape used for a mod's `tool.call` guard also fits guards on `prompt.submit` and `config.set`. The handler tests `next.called`, which tells whether the hook had already passed the event along. When it's false, the handler returns the refusal for that event, and the two differ: `drop` for prompts and `deny` for configuration. `promptGuard` and `configGuard` are her own hook functions:

```javascript
on('prompt.submit', promptGuard).catch(async ($, e, next) => {
  if (next.called) return next(e)
  return { drop: 'The prompt check failed.' }
})

on('config.set', configGuard).catch(async ($, e, next) => {
  if (next.called) return next(e)
  return { deny: 'The config check failed.' }
})
```